An accountant steps out for lunch just as her expense agent's tool asks for consent at a link. The developer behind the app wonders whether to build a countdown, assuming the request will expire or be refused by default.

No countdown is needed in Claude Managed Agents on Amazon Bedrock (beta API). The request arrives as an `agent.mcp_elicitation` event, meaning an MCP server needs a person to act. The application shows it to her, then sends a `user.mcp_elicitation_response` event whose `mcp_elicitation_id` is the elicitation's `id`. These fields of the returned event show the link between the two:

```json
{
  "type": "user.mcp_elicitation_response",
  "mcp_elicitation_id": "sevt_01ABCDEFGHJKLMNPQRSTUVWX",
  "response": { "type": "accept" }
}
```

Until the answer comes, or a `user.interrupt` reaches the thread, the call waits with no default answer and no time limit. Answering works only while the session accepts events; a terminated or archived session accepts none.